**Samuel Messing on Slack's collaboration with Anthropic**

Samuel Messing, VP of Engineering for search and AI at Slack, is quoted in Anthropic's case study on the company. "Slack's close collaboration with Anthropic has helped our Engineering and Product teams accelerate prototyping and model testing," he said. Messing continued: "By leveraging Claude's advanced AI capabilities, we've been able to create meaningful improvements across the Slack platform."